**Set the Claude Desktop release channel to `Stable`. Devices are still a week or two behind. Why?**

The capital letter is the problem. Claude Desktop's `releaseChannel` managed-configuration key (since version 3.1623.0) needs its value in lowercase: `stable` or `staggered`. A value the app cannot read, and `Stable` is one, is read as `staggered`.

That puts your devices on the slower channel, which usually updates on Thursdays and is typically 7 to 14 days behind `stable`, security fixes included. Change the value to `stable` so that devices take each release as it rolls out. Leaving the key unset has the same result, because an unset `releaseChannel` means `stable`. An unreadable value and a missing value therefore lead to opposite channels.